To retrieve Zoom Phone call history using `from` and `to` values, server code can encode both as query parameters and fetch the `/v2/phone/call_history` path on `api.zoom.us`. The encoding takes one line, and the request URL then uses its result:

```javascript
const qs = new URLSearchParams({ from, to }).toString();
const res = await fetch(`https://api.zoom.us/v2/phone/call_history?${qs}`, {
  headers: { Authorization: `Bearer ${accessToken}` },
});
```

These lines open `getCallHistory(accessToken, from, to)`, one of two JavaScript service functions in the Phone API Service Pattern example that ships with the Zoom plugin in Anthropic's knowledge-work-plugins GitHub repository.